Marta maintains a small server that lets an AI assistant read her team's design notes by URI. When someone asks for a note that was deleted, her server answers with JSON-RPC error `-32002`, the number she copied from the Model Context Protocol (MCP) specification. A colleague told her the number had changed.

The change came from SEP-2164, "Standardize Resource Not Found Error Code", a Standards Track MCP proposal created 2026-01-28 that reached Final status. The specification of that time recommended `-32002`; SEP-2164 replaced it with `-32602` (Invalid Params). Her reply for a missing note becomes:

```json
{
  "jsonrpc": "2.0",
  "id": 2,
  "error": {
    "code": -32602,
    "message": "Resource not found",
    "data": {
      "uri": "file:///nonexistent.txt"
    }
  }
}
```

A Final SEP is a historical record of the accepted design, so Marta should confirm requirements against the current MCP specification and its changelog.